The firewall at Omar's institute blocks the one-command HTTPS connection he tried for his geophysics group's Linux server. He already logs in to that server from his laptop every day with SSH.

Claude Science offers SSH for exactly these cases: a firewall blocks remote control (the recommended HTTPS method), or the user already relies on SSH. The connection is made from the Claude desktop app, version 18.57950 or later. Omar goes to **Science**, selects **Add compute** under **Remote compute**, then selects **Connect over SSH instead** if it appears.

SSH comes with two conditions. Claude runs shell commands as Omar, without a sandbox, so it can do anything he can on that machine, including changing and deleting files. His laptop also has to stay awake with the app open while Claude works, so letting it sleep during a job is not an option.